**Making a profile billable when your organization is limited to billing customers**

A create request with only a name and `reference_id` is not enough for every organization that uses Linked billing, a Claude Platform OAuth beta. If Anthropic has limited yours to billing customers, the user profile (the customer's record) that results is one you can't bill. The missing field is `"access_type": "passthrough"`. Send it at creation for new profiles. For profiles that you made earlier, the fix is an update to `access_type`.